**Reporting a Claude Code permission prompt as unwanted**

A permission prompt that displays the hint `report unwanted prompt` can be reported from the keyboard in Claude Code v2.1.335 or later by pressing Ctrl+X R. From v2.1.337, Ctrl+X Ctrl+R is a second default. Reporting does not answer the prompt, so it stays waiting for a response. A custom shortcut has three constraints: it goes in the `PermissionPrompt` context of `~/.claude/keybindings.json`, it consists of letter keys only, and its first key carries Ctrl or Alt. The action to bind is `permissionPrompt:reportUnwanted`.